Beekeepers open a hive-management app in fields with patchy signal, so a long-lived connection for tracking the agent's seasonal task calendar keeps dropping. The developer wants a quick check on each app launch.

The calendar is an outcome in Claude Managed Agents (beta, header `managed-agents-2026-04-01`), a job that a grader evaluates against a rubric. Its status can be followed in two ways. A client with a steady connection listens on the event stream for `span.outcome_evaluation_end`. Otherwise the app's backend polls the session:

```
GET /v1/sessions/{session_id}
```

The field to read in the response is `outcome_evaluations[].result`. Until an evaluation completes, it reports `pending`, `running` or `evaluating`, and all three should display as still in progress. After completion it holds a value such as `satisfied`.